**New workspace or existing one for CMEK on Claude Platform?**

A new one is the ideal choice. To use customer-managed encryption keys (CMEK) with Google Cloud KMS on Claude Platform, you need a workspace that retains data. An existing workspace can meet that requirement, but the data already in it stays under Anthropic's key instead of moving to yours. Starting with a fresh workspace avoids having that older data alongside data under your Cloud KMS key. The same workspace prerequisite applies on Claude Models on Google Cloud (Anthropic managed).

Claude Enterprise has a different thing to prepare for. Some features turn off or change when CMEK is in use there, so find out which ones before you start the setup.